**Only the sessions with memory stores are failing**

*Odd pattern: my custom code launches the worker, and work items fail whenever the session has a memory store attached. What should I check?*

Check that the work item's `secret` (`Secret` in C# and Go) reaches the worker. In self-hosted Claude Managed Agents (beta), a worker with memory support enabled fails a work item that arrives without a secret when its session has memory stores attached. It does this instead of letting the session proceed without memory. When your own code launches the worker, forwarding the work item's secret is a requirement. Disabling memory support isn't a fix: the session would then run without its stores even though the system prompt still describes them.